`initial_events.user_message.content.text` is the text content block of an initial user message in the `anthropic_beta_deployment` resource, part of the Anthropic Terraform provider. The block is an object, and the actual wording lives in a nested string that is also named `text`. The result is the doubled form `text = { text = "..." }`.

```terraform
initial_events = [
  {
    user_message = {
      content = [
        {
          text = { text = "Compile yesterday's orders into report.md." }
        },
      ]
    }
  },
]
```